Priya maintains a Model Context Protocol (MCP) server for a bike rental shop. Customers pick a bike by reading a long text list, and she would rather show them something clickable. She has been collecting forum snippets and wants both the rules and a library from one trustworthy place.

MCP Apps fits, because it is the official extension for interactive user interfaces over MCP. The extension specification and its SDK live together in one GitHub repository, modelcontextprotocol/ext-apps, at https://github.com/modelcontextprotocol/ext-apps. The specification is in that repository's `specification` directory, and the SDK package is named `@modelcontextprotocol/ext-apps`. Priya can read how UI resources are declared, then build with the package. The reference implementation is in TypeScript. The MCP Apps Working Group coordinates SDK support for other languages with the SDK Working Group.